**Q: Has anyone at Cooke said publicly what changed once they paired Claude with monday.com?**

Patti Stevens, director of strategy at the family-owned seafood company Cooke, is quoted in Anthropic's August 20, 2026 article on monday.com. She said: "Together, monday and Claude help us read team capacity and make smarter allocation calls." Stevens then contrasted the old and new roles of the platform: "Monday used to be a platform we had to update. Now we operate from it." Her comments concern capacity and allocation, which fits resource management, one of the three areas Cooke runs on Claude and monday.com alongside project delivery and contract management.